"I only need to change one option for our warehouse's phones," a logistics administrator named Piet tells a colleague, "so which call touches just that?"

In the Zoom Phone API, a site's individual settings have their own path, `/phone/sites/{siteId}/settings/{settingType}`. The first placeholder identifies the phone site and the second names the kind of setting. The endpoint inventory `phone.md` in the Zoom plugin for Claude lists four methods there, with their operation IDs:

```
GET    getSiteSettingForType   read a site setting
POST   addSiteSetting          add a site setting
PATCH  updateSiteSetting       update the site setting
DELETE deleteSiteSetting       delete a site setting
```

Piet can read the current setting with `GET` and then change it with `PATCH` on the same path. The inventory notes that scope names are defined per operation, so he should check Zoom's API Hub operation page for the exact scopes before implementing either call.